Enable group mappings is a toggle in Claude and Claude Console that controls role or seat tier assignment according to group membership in the Identity Provider (IdP). It can be combined with either Just-in-time (JIT) provisioning or SCIM directory sync. The option shows up inside the User provisioning section of the organization's settings after one of those two modes has been selected as the provisioning mode.